Before switching models for a Claude-powered real estate listing generator, a developer runs both candidates and copies the model name from a config file into every result. Nothing confirms which model actually answered.

The `/claude-api build-eval` workflow has the runner record `model` on each `results.jsonl` row from the API response rather than from config, so a swap that did not take is visible. The runner should also assert it: fail the attempt loudly when the response's `model` differs from the requested one beyond documented alias-to-snapshot resolution. A silently substituted model, from a provider fallback or a capacity reroute, invalidates the comparison. Such mismatches are logged in `errors.jsonl`.

That check has a gap, since silent fallback may not appear in response fields at all. Where the provider exposes usage or billing records, the aggregate should be cross-checked against them.